**Q: Our Phase 2 sample size rests on the effect we saw in a small Phase 1 group. I'm a bit nervous about that. Can Claude stress-test it?**

Your caution is justified, because an effect size from a small Phase 1 cohort may be an overestimate. After Claude drafts the clinical trial protocol, ask how statistical power shifts under a weaker effect:

```
How does our power change if the effect is smaller than we assumed?
```

In one example, for illustration purposes only, Claude showed power of 90%, 77% and 58% for effects of 3.0, 2.5 and 2.0 points. Whatever figures Claude gives for your trial, have a biostatistician confirm the sample size.